An engineering manager, Kwame, is about to approve an internal dashboard built on the Claude API's calls for working with tunnels, and he asks how stable those calls are before the team relies on them for a year.

They are not yet stable. The Tunnels API, which includes endpoints such as `GET /v1/tunnels/{tunnel_id}/certificates`, is in research preview. Two conditions follow. Each request has to carry the header `anthropic-beta: mcp-tunnels-2026-06-22`. And the API may change without a deprecation period, so the team cannot count on a transition phase in which the old behavior keeps working.

Kwame approves the dashboard on the condition that all tunnel calls live in one small module that sets the beta header, which keeps any later fix to a single place.